Whose machines should execute an agent's shell commands and other tool calls? Claude Managed Agents gives two answers. If Anthropic should manage the infrastructure, the session gets an isolated Linux container, which the platform calls a cloud sandbox. If the tool calls should execute on infrastructure that you own, the feature to use is self-hosted sandboxes. The second choice does not bring the model along with it, because Claude itself stays on Anthropic's side and only the tool execution happens on yours.